Suppose a shopper asks a support chatbot built on Claude what is in their order and then asks to cancel it. Handling that conversation means finding the customer's information, pulling up the order details and carrying out the cancellation for them. The Claude capability that supports all three steps is tool use, which integrates live data into replies so that service is tailored to the individual and handled efficiently.